An aquarium keeper sends three water-chemistry readings in quick succession while the agent is still working on the first. The app wants to show which ones are waiting and which have been dealt with.

Events on a Claude Managed Agents stream carry `processed_at`. For a client-sent `user.message` or `user.interrupt`, it is `null` while the event is queued behind earlier ones. Once processing finishes, it holds an ISO 8601 timestamp. The same event therefore appears twice, once in each state. In TypeScript:

```ts
const stream = await client.beta.sessions.events.stream(session.id)

for await (const event of stream) {
  if (event.type === 'user.message') {
    console.log(event.id, event.processed_at ?? 'waiting')
  }
}
```

There are exceptions. `user.define_outcome`, `user.custom_tool_result` and `user.tool_result` arrive with the timestamp already set, and a `user.interrupt` sent while the session is paused at its budget never appears.